`cmek_key_disabled` and its sibling `cmek_key_network_blocked` report one condition in the Plugins API for Claude Enterprise organizations: the organization's customer-managed encryption key is unavailable. Both arrive with status 400. While the key is out of reach, archive downloads, creates, version creates and served-version changes return one of these codes. Restoring the key clears them.

```json
"details": {
  "error_code": "cmek_key_disabled"
}
```